Comparing channels side by side is the aim of the reporting described for one Claude marketplace plugin, which reads Tag Manager, Search Console and Google Analytics (GA4) together with the ad platforms. Its listing names eight measures: blended return on ad spend (ROAS), cost per acquisition (CPA), cost per click (CPC), click-through rate (CTR), conversion rate, impression share, advertising cost of sales (ACoS) and total advertising cost of sales (TACoS). That plugin is the Adspirer Ads & Performance Marketing Agent.